A `search_result` block in a `user` message falls under the citations rule that Claude API version `2026-10-21` added to the Messages API. When a `text` block nested in the `search_result` block has a non-empty `citations` array, the request returns a 400 error. The outcome matches that of a `text` block with a non-empty `citations` array placed directly in the `user` message: the extra level of nesting made no difference under the `2026-10-21` rule.